**Q: I read that web search has dynamic filtering now. I can use that version wherever search is offered, right?**

Not everywhere. Claude's web search server tool is generally available on the Claude API, Claude Platform on AWS, Google Cloud Vertex AI and Microsoft Foundry, and is absent from Amazon Bedrock. Vertex AI supports only the basic `web_search_20250305`, without the `_20260209` dynamic filtering. Foundry deployments that are Hosted on Azure are also limited to `web_search_20250305`.

Web fetch reaches fewer platforms. It is GA on the Claude API, Claude Platform on AWS and Foundry, where Hosted on Azure deployments get only the basic `web_fetch_20250910`. Neither Bedrock nor Vertex AI supports web fetch, so a Vertex AI app can have basic search but no fetch.